**I've been putting off adding an example to my Claude prompt because writing a polished, realistic competitor profile would take all afternoon. That's required, right?**

It isn't. A sample output can be a skeleton with a made-up name and a short note on what belongs in each field. Anthropic's competitor template is written that way, and three of its fields look like this:

```text
<name>Rival Inc</name>
<overview>A 50-word summary.</overview>
<strategy>A 30-word strategic response.</strategy>
```

"Rival Inc" is a dummy company. The other two lines contain no analysis at all; they describe the content and set length targets of 50 words for the overview and 30 words for the strategy. In the sample reply for that prompt, Claude replaces those notes with written profiles of AcmeGiant and AcmeDataCo.